A teammate reviewing your Rust project asks that connections to the Claude API be encrypted by the operating system's own TLS library rather than by rustls. Anthropic's beta Rust SDK supports that choice through a Cargo feature, meaning an optional capability of the crate that you switch on by name. The name to use is `native-tls`, and you add it from the project directory:

```bash
cargo add anthropic --features native-tls
```